Short recaps work fine in a board-game publisher's Java tool, yet requests for a complete rulebook draft fail on the office network with nothing returned. Those requests set a large `maxTokens` value and wait for the whole answer in one piece.

That combination is the risk. Some networks drop connections that stay idle for a while, and a long non-streaming request can then fail or time out without any response from Anthropic. Non-streaming requests in the Anthropic Java SDK also time out after 10 minutes by default. The SDK pings the Claude API periodically to keep the connection alive, which reduces the impact of such networks.

Streaming, where the response arrives in pieces, is the recommended option for longer-running requests. The rulebook call should stream, and a large `maxTokens` without streaming is best avoided.